# How many required fields are left? Building beta objects in Java SDK v3

Java SDK v3 for the Claude API (API version 2026-10-21) removes the single-member enums that required `type` fields used to have. Almost all of them belonged to classes in `com.anthropic.models.beta`, in the `agents`, `deploymentruns`, `deployments`, `dreams`, `environments`, `memorystores`, `sessions`, `userprofiles` and `vaults` packages. The builder now supplies the value as a `JsonValue`, which is how `TextBlockParam` behaved all along. To see how a class is constructed in v3, count what it still requires once `type` is out of the picture.

**One required field remains.** The builder works without the `.type(...)` call, and the class also gains a factory method that takes the remaining field. For the Managed Agents text block, `.type(BetaManagedAgentsTextBlock.Type.TEXT)` is removed and either form below is valid:

```java
BetaManagedAgentsTextBlock a = BetaManagedAgentsTextBlock.builder()
    .text("Hello Claude!")
    .build();
BetaManagedAgentsTextBlock b = BetaManagedAgentsTextBlock.of("Hello Claude!");
```

**No required field remains.** The class has no `of(type)` any more, and unions containing it drop the overload that accepted the enum, for example `ofAlwaysAllow(type)`. An empty builder does the job:

```java
BetaManagedAgentsAlwaysAllowPolicy.builder().build();
```

**The `type` was optional to begin with.** Nothing is removed. `BetaManagedAgentsBashToolConfigParams` is an example whose `type` is still an enum.

Reading follows from the new representation. A one-value field has no `type()` accessor, and `_type()` hands back a `com.anthropic.core.JsonValue`:

```java
if (message._type().equals(JsonValue.from("agent.message"))) {}
```

That line replaces a comparison of `message.type()` with `BetaManagedAgentsAgentMessageEvent.Type.AGENT_MESSAGE`. A union's `is*()` and `as*()` methods and its visitor work as they did, so keep using them to distinguish variants.